**Q: Does Anthropic's Product Management plugin have anything for going over product numbers? How do I call it?**

Yes. The Product Management plugin, published in Anthropic's GitHub repository anthropics/knowledge-work-plugins, includes a skill named metrics-review. Its job is to review and analyze product metrics, identify trends and surface actionable insights. The usage line is:

```
/metrics-review $ARGUMENTS
```

In place of `$ARGUMENTS` you give a time period or a metric focus; the skill's argument hint reads `<time period or metric focus>`. So you can point it at a stretch of time, such as last month, or at the metric you care about. The plugin is designed primarily for Cowork, Anthropic's agentic desktop application, and it also works in Claude Code.